The AI Governance Currency Watch, a list of fast-moving AI laws at `references/currency-watch.md` in Anthropic's AI Governance plugin (anthropics/claude-for-legal), includes instructions for its own upkeep. It asks to be updated when a date it lists has passed or a rule it lists has changed, and whoever updates an entry is to change the last-verified date at the top as well. The file gives its reason in one line: "A stale watch list is worse than no watch list — it looks current while being wrong."